A help-desk router sorts tickets into three queues: `billing`, `shipping` and `returns`. The model sometimes invents a fourth label, such as "refund question", and the routing code has nowhere to send it.

Structured outputs on the Claude API fit this problem. Set through `output_config.format`, they make the response follow a schema, and an `enum` in that schema limits a value to a fixed list of options. Listing the three queue names as the `enum` for the category field keeps the label within that list. No prefill (a trailing `assistant` message that starts the reply) is needed.

One exception applies by model version. On Claude 5.5 and earlier models, capitalization isn't covered by that limit. A router running on Claude Haiku 5.5, for example, should compare the returned label to its queue names without regard to case.